**Q: Personal connectors for Claude Tag in Slack came to Team plans first, right?**

That's correct. When Anthropic announced the beta feature on September 24, 2026, it said the ability for Claude Tag to use a person's own connectors in Slack channels was "Rolling out now on Team plans, with Enterprise to follow." Team was the account type listed for the release, and Enterprise plans were described as coming afterward. The feature lets Claude Tag use connectors such as a user's calendar, drive, or CRM accounts for a request that the same user makes in a channel.